A developer builds an activity timeline for a video rendering studio's assistant. Her code pairs each tool request with whichever event comes next and shows that as the outcome. Now a render job's row sometimes displays a chat message where the result belongs.

Her session uses async tools in Claude Managed Agents (beta, header `managed-agents-2026-04-01`), which let the agent keep working and answer messages while calls run. In such a session, other events can come between a call's event and its result event. One possible order, where `E1` is the ID of the call's event, looks like this:

```text
agent.custom_tool_use      E1
user.message
agent.message
user.custom_tool_result    E1
```

Position on the stream is no guide here. The timeline should match each result to its call by ID, so the `user.custom_tool_result` for `E1` attaches to the render call however many events arrived in between.